# Questions and answers on the Zoom Video SDK UI Toolkit

These answers follow the pre-built video UI guide in the partner-built Zoom plugin for Claude. The UI Toolkit is Zoom's set of ready-made video components for web applications.

**What has to be installed?**
The toolkit comes from `npm install @zoom/videosdk-zoom-ui-toolkit`. React 18 is a required peer dependency, added with `npm install react@18 react-dom@18`.

**How long does the example session token last?**
Two hours. The token is a JWT, and the example sets `iat` to the current time in seconds and `exp` to the current time plus 7200 seconds.

**What else does the payload contain?**
It has `app_key`, read from `process.env.ZOOM_VIDEO_SDK_KEY`, along with `role_type`, `tpc` for the session name, and `version: 1`.

**How is the token signed and returned?**
The example route, `api/zoom-token/route.ts`, calls `KJUR.jws.JWS.sign` from `jsrsasign` with the HS256 algorithm and `process.env.ZOOM_VIDEO_SDK_SECRET`. It ends with `return Response.json({ signature: token });`.

**What happens when the React component goes away?**
The function returned by `useEffect` calls `closeSession` with the container element first and `destroy()` second. A `mounted` flag, set to `false` in that same function, keeps the component from joining a session if it unmounted while asynchronous initialization was still running.

```typescript
uitoolkitRef.current.closeSession(containerRef.current);
uitoolkitRef.current.destroy();
```

**When is the toolkit the wrong choice?**
The guide sends four kinds of project to the raw Zoom Video SDK: those needing raw video or audio data for processing, those wanting a custom rendering pipeline, those building non-standard video experiences, and those requiring complete custom UI control.